**What happens to browser jobs already scheduled in the extension**

A Team or Enterprise user who earlier scheduled recurring work inside the Claude in Chrome extension does not lose it: those jobs continue to run. Adding further ones remains possible from the classic side panel. The items in question are shortcuts, the extension's older mechanism for saving a prompt and reusing it. Scheduled tasks in Claude are the general way to run a task on a schedule.